**Q: To save tokens, I plan to shorten the user's first few messages once a Claude Fable 5.2 conversation gets long. Any side effects?**

One to plan for: your thinking blocks. Shortening those messages is an edit to earlier turns, and on Claude Fable 5.2 (`claude-fable-5-2`) editing earlier turns invalidates thinking blocks. Switching thinking off is no way around the issue, because adaptive thinking, where the model decides how much to think, is always on for this model and can't be disabled. The topic is called preserved thinking, and Claude Platform has a documentation page under that name. Read it before you build the trimming step, so the design accounts for the invalidation.